**Q: What units and types does `timeout` accept on Anthropic's Python client? I'm coming from a library that counted in milliseconds.**

A plain number is read as seconds. The `timeout` setting of the Anthropic Python SDK takes one of two forms. The first is a float, so this client has a 20-second timeout:

```python
client = anthropic.Anthropic(timeout=20.0)
```

The second is an `anthropic.Timeout` object, for granular control with separate `read`, `write` and `connect` values:

```python
client = anthropic.Anthropic(
    timeout=anthropic.Timeout(60.0, read=5.0, write=10.0, connect=2.0),
)
```

Without either, the default is 10 minutes. On SDK 1.0 or later, don't substitute `httpx.Timeout` for the object form, because objects from the `httpx` package are rejected or fail at request time.